Two prototypes exist for an auction house's bidding helper: one in PHP beside the catalog website, one in Rust beside the bid engine. The product brief asks that Claude look up lots automatically and that bidders see its reply while it is being written.

Neither prototype can get both behaviors from the Claude SDK tool runner, the beta helper that executes tools and manages the request/response cycle. The gaps differ. PHP has a tool runner, `$client->beta->messages->toolRunner(...)`, but streaming is not currently available with it. Rust has no tool runner at all, so Rust code uses the manual loop, in which the application handles tool calls, tool results and conversation management itself.

If the team wants a runner that streams each turn's events, the SDKs that offer one are Python, TypeScript, C#, Go, Java and Ruby.